**A note that something didn't finish after resuming Claude Code**

If a resumed Claude Code transcript contains a note about unfinished work, it marks a workflow, background subagent, or background Bash command that ended when the previous process did. Loading a conversation from its transcript does not bring back background Bash tasks or monitor tasks. The kind of task that does return, subject to exceptions, is the session-scoped scheduled task.